**`anthropic-ratelimit-unified-*` headers through a Claude Code gateway**

`anthropic-ratelimit-unified-*` names a family of response headers that a gateway should forward to Claude Code on every response, with the upstream's values unchanged. Claude Code uses them in two situations. On successful responses, they let it show usage against plan limits to developers who are signed in with claude.ai. On a `429` response, they let it distinguish a plan limit or spend cap from a temporary throttle.